**`BetaContentBlockParam`: the request-side block type (Anthropic C# SDK, beta)**

`BetaContentBlockParam` represents a content block inside a message sent to the beta Messages endpoint of the Claude API. Its response-side counterpart, `BetaContentBlock`, is what `BetaMessage.Content` holds, and a value of that type cannot be assigned to `BetaContentBlockParam`. C# offers no `.ToParam()` method to bridge the two. The constructor does the job instead: pass it the `Json` of the response block.

```csharp
foreach (BetaContentBlock block in resp.Content)
{
    var param = new BetaContentBlockParam(block.Json);
}
```